Higher education institutions have a version of Claude tailored for them, and Anthropic calls it Claude for Education. The audience separates it from Claude for Teachers, which is offered to U.S. K-12 schools and districts. Northeastern University is one of the institutions that had campus-wide access when Claude for Education launched.